**Questions and answers: which Claude API version does my Python code use?**

*Do my requests use an API version even though I never chose one?*
Yes. Every request to the Claude API uses an API version. When you call the API through the Anthropic Python SDK (the `anthropic` package), your requests use the API version that was current when your SDK's major version was released. The major version is the first number in a release such as 2.0.0.

*A new API version exists. How do I move my Python application to it?*
Upgrade the SDK to a new major version. The API version is tied to the SDK's major version, so the major upgrade is the step that moves you.

*Will a minor upgrade of `anthropic` switch my API version?*
A minor upgrade keeps you on the same major version, and the major version determines the API version that your requests use.

*Which SDK release do I need for API version `2026-10-21`?*
Version 2.0.0 of the Python SDK is the first to use `2026-10-21`. An application on an earlier major version gets there by upgrading to 2.0.0. The guide titled "Migrating to API version 2026-10-21" explains how to upgrade.

*If minor upgrades keep the API version, are they always backward compatible?*
Not always. The package generally follows SemVer (Semantic Versioning) conventions, where breaking changes belong in major versions, but certain backward-incompatible changes to the SDK may be released as minor versions. Staying on one major version holds the API version steady without ruling out those SDK changes.